**Which Zoom MCP server was bundled and which was dropped**

The Whiteboard MCP (Model Context Protocol) server was taken out of the bundled plugin surface, while configuration for the main Zoom MCP server was placed in `.mcp.json`. Both changes appear as "Unreleased" changelog entries, worded "bundled the main Zoom MCP server configuration in `.mcp.json`" and "removed the Whiteboard MCP server from the bundled plugin surface". The changelog is that of the Zoom plugin for Claude, a partner-built plugin for planning, building and debugging Zoom integrations, hosted in anthropics/knowledge-work-plugins on GitHub.